**401, 403 and 404 from the Claude Code routine fire endpoint**

The experimental routine fire endpoint starts a run of a Claude Code routine, a saved configuration on Claude Code on the web. Three of its errors concern credentials, access and existence:

- 401 `authentication_error`: the `Authorization` header has no bearer token, or the token does not match this routine.
- 403 `permission_error`: the account or organization lacks access to the endpoint.
- 404 `not_found_error`: the routine does not exist.

Calling the endpoint requires a claude.ai account on Pro, Max, Ultra, Team, or Enterprise with Claude Code on the web enabled.